**Q: How do I know when a background task is over? Python Agent SDK.**

You receive a `TaskNotificationMessage`. The Python Agent SDK emits this dataclass, a subclass of `SystemMessage`, when a background task reaches an end, and that covers three cases: the task completes, it fails, or it is stopped. Its arrival therefore tells you the task has ended, and you still need to read its `status` field to learn whether it succeeded.

The tasks that produce it include Bash commands started with `run_in_background`, Monitor watches, and subagents running in the background.

```python
if isinstance(message, TaskNotificationMessage):
    print(f"task {message.task_id} ended: {message.status}")
```

For updates while the task is still running, the SDK has a separate type, `TaskProgressMessage`.